**What a guaranteed tool call costs in Claude's reasoning**

An order-lookup bot might insist that Claude always call a tool. Under adaptive thinking in the Claude API, that demand is honored, but the reply begins directly with the call and carries no thinking block. Deprecated extended thinking refuses the same demand with a 400 error. Certain models lack support for forcing a call altogether and turn it down on each request. This behavior is forced tool use, requested through the `any` or `tool` value of `tool_choice`.